**An evaluation score of 2.32 that became 3.92**

A jump in evaluation score from 2.32 to 3.92 came from changing a single line of a prompt for Claude. The task was meal planning for an athlete, and the edit turned the opening question into a specific instruction beginning with the verb "Generate." These numbers belong to one worked example in Claude Academy's "Claude with Amazon Bedrock" course, where they show the effect of making a prompt's first line clear and direct.